To give a law clinic student an ordered set of leads, a research roadmap first names the jurisdiction and practice area, then the clinic's own matching seed documents (materials uploaded by the supervising attorney). Unverified statutory starting points with VERIFY flags come next, followed by case law areas, not individual cases. After those are administrative or regulatory sources where they apply, secondary sources meant for framework and not citation, search terms, and uncertainty flags. That layout is the output template of the `research-start` skill in the legal-clinic plugin of Anthropic's claude-for-legal repository.